What `read:compliance_org_data` grants in Claude's Compliance API falls into three parts. A Compliance Access Key with it reads organization metadata (names, types, roles, and groups), the effective settings in force for organizations under the parent organization, and an organization's Security posture, meaning the current results of most of its security controls with the attestations that the response shows. It does not list users or group membership, which require `read:compliance_user_data`. Reading who made an attestation, a user ID where the endpoint returns it, takes both scopes together.